A museum's archiving agent has Claude operate a desktop cataloguing program and look up artists on the web. Its dispatcher waits for a tool called "computer" or "browser" and logs "unknown tool" for every call.

In the Claude API, computer use and browser use are toolsets: groups of member tools. When Claude calls a member, the `tool_use` block's `name` is the member itself, such as `screenshot` or `navigate`. The block also carries `toolset_name`, whose value is `"computer"` or `"browser"`. Code should route these blocks on both fields together.

In Python, with each block parsed as a dictionary and `handlers` as the agent's own lookup table:

```python
key = (block.get("toolset_name"), block["name"])
result = handlers[key](block["input"])
```

The pair identifies which toolset the call belongs to and which member to execute. The `tool_result` sent back must repeat the same `toolset_name`, or it is rejected.